Photos from a plant-care app arrive in whatever format and size each phone produces. The developer wants Claude to look at a leaf and describe what is wrong with it. She has no rule yet for which uploads to accept or how far to shrink them.

Image input on Claude Platform is called Vision. It has a defined set of supported image formats and size limits, and the token cost of an image is tied to its resolution. Her upload step should therefore check each photo's format and size against the published values. Her choice of resize target is also a cost decision.

The formats, limits, resolution and token cost details, and code examples are at `https://platform.claude.com/docs/en/build-with-claude/vision.md`. She reads the actual numbers there before writing the validation.